The Proposed Agenda in the fictional Miller sample of `/pre-meeting` output, part of Anthropic's Claude for Financial Advisors plugin, is a numbered list of five time-boxed items for a 45-minute client meeting. It begins with how both clients are feeling, including Casey's work news and the new grandchild (10 min). Next come the quarter, the equity drift and whether to rebalance (15 min), a Roth conversion opportunity (10 min), and the open items on the umbrella policy and 529 (5 min). Next steps take the final 5 minutes.